**Are `org:billing_attribution` and `billing:attribution` just two spellings of the same Claude scope?** *I see both in our codebase and assumed one was an alias.*

They aren't interchangeable. In Claude Platform OAuth (beta), `org:billing_attribution` is deprecated, and `billing:attribution` is the scope to use.

Connections that customers approved under the deprecated scope also behave differently at the revocation endpoint, `https://auth.claude.com/v1/oauth/revoke`:

- Sending such a connection's access token in the `token` parameter ends only that token. The connection stays up. To end it, send `connection_id` or `user_profile_id` instead.
- After the connection has ended, one of its access tokens might keep working until it expires.

With `billing:attribution`, revoking any of the connection's tokens ends the connection and all of its tokens.